**`client.beta.sessions.events.list` for collecting advisor thread ids (Python)**

`client.beta.sessions.events.list` returns the event log of a Claude Managed Agents session (beta). Filtering it for `session.thread_created` events whose `agent_name` is `anthropic.advisor` yields one event per consultation with the advisor, the stronger model in the agent's roster. Each event's `session_thread_id` is the id of that consultation's thread. Here `client` is `anthropic.Anthropic()` and `session` is the session object:

```python
BETAS = ["managed-agents-2026-04-01"]
advisor_thread_ids = [
    ev.session_thread_id
    for ev in client.beta.sessions.events.list(session.id, limit=1000, betas=BETAS)
    if ev.type == "session.thread_created" and ev.agent_name == "anthropic.advisor"
]
```